The office at a mid-sized architecture firm is moving floors, and office coordinator Lena has to tell everyone in the company chat. She wants help producing a tidy message, but she also wants to read it over before the whole firm sees it.

The Slack plugin for Claude Code, part of Anthropic's knowledge-work-plugins repository under `partner-built/slack`, offers `/slack:draft-announcement <topic>` for this. The command takes a topic, drafts a well-formatted Slack announcement about it, and saves the result as a draft. Lena would type:

```
/slack:draft-announcement office move to the fourth floor
```

The words after the command name fill the `<topic>` slot. Since the outcome is a saved draft, it suits her wish to check the wording first.